The GIS Cloud MCP server gives Claude tools for removing items from a GIS Cloud account. Its Claude marketplace listing names these deletion tools:

```
delete_map
delete_layer
delete_feature
delete_form
delete_table
delete_table_row
delete_bookmark
delete_file
```

The listing also says that the server uses a propose-confirm model, in which the user approves every write and destructive actions are clearly flagged.